**Sent in lowercase, possibly received otherwise**

Header names that start out lowercase at Anthropic can reach an AI security server with different capitalization, because proxies are free to change it. Case-insensitive lookup solves this for all three signature headers of Inference hooks, the Claude Enterprise feature that asks an organization's HTTPS service to allow or deny requests. One of the three gives the server its idempotency key: an identifier unique to the delivery, which also appears in the body as `request_id`. That header is `webhook-id`.